A mechanic at an auto repair shop is pulled off a job to talk with an applicant. He half remembers that the shop is hiring, but not the reason, and he doesn't know whether this is an early conversation or a late one. The interview guide recommended by the job-post-builder skill, part of Anthropic's small-business plugin, opens with a Role Summary that answers both questions. The Role Summary is a single paragraph. It reminds interviewers what the company is hiring for and why. It also states which stage of the hiring process the guide covers, such as a phone screen or a full loop. Whoever writes the shop's guide would put this paragraph first, ahead of the stage map, question bank, rubric and debrief instructions.